Handoff notes are due for a tool that translates furniture assembly leaflets with Claude. The departing developer is filling in a table that lists each platform capability the tool uses and how its data is handled, and the row for reading documents is still blank.

The capability is PDF support, which the tool uses by sending a `document` content block to the Messages API. PDF support is eligible for zero data retention (ZDR), and the applicable endpoint is `/v1/messages`.

The entry needs a qualifier, because restrictions apply to Covered Models. A bare "yes" would drop that condition. An accurate row reads: "PDF support, `/v1/messages`: eligible for zero data retention; restrictions apply to Covered Models." She also records which Claude model the tool calls, so that the next maintainer can check whether it is one of the Covered Models.